Your plan and your country together determine whether you can use Claude Duet while it is in research preview. Someone who already works in the Claude app should therefore check eligibility before counting on this separate, proactive agent app. The place to look is the help center, which has the list of who can get access to Claude Duet.